**Q: We haven't settled on a study design yet. I guess it's too early to bring Claude in on the protocol?**

It isn't too early. Ask Claude to use the Clinical Trial Protocol skill in Research Only mode, which gets you the research without a protocol draft. In that mode Claude can summarize its research and suggest a study design, and you can continue to a full protocol afterward.

The skill needs code execution and web search, and its README section should be reviewed before use. If Claude draws on FDA guidance in its research, ask it to link and quote that guidance, and search the FDA's guidance yourself as well, since Claude may miss relevant documents.